Support replies at a furniture-assembly helpline have always been capped at `max_tokens=1000`. Now the developer wants Claude Haiku 4.5 to reason about mismatched part numbers before replying, and wonders whether 800 tokens of reasoning will fit under that cap.

It won't. On the Messages API, the setting is extended thinking: `thinking` set to `{"type": "enabled"}` with `budget_tokens`. The budget must be at least 1,024 tokens, which rules out 800. It must also be less than `max_tokens`, so that the answer has room, which means the cap has to rise. In Python:

```python
response = client.messages.create(
    model="claude-haiku-4-5",
    max_tokens=3000,
    thinking={"type": "enabled", "budget_tokens": 1024},
    messages=[{"role": "user", "content": "My box has bolt B7 but step 4 says B9."}],
)
```

Extended thinking is deprecated, and Claude 4.7 and later models reject it with a 400 error.